An online furniture shop has an assistant that answers questions about a catalog of text and product photos, sent through the Claude Messages API. The backend rebuilds the catalog for every request, occasionally rewording a heading or substituting a different photo. Savings from reusing earlier work come and go.

Prompt caching reuses a processed prompt prefix only on an exact match. A cache hit needs 100 percent identical segments, covering all text and all images up to and including the block marked with `cache_control`. One altered heading or one swapped photo in that span is enough to miss.

The developer should build the catalog content once and send it unchanged on each call. If `cache_control` is set on individual blocks (explicit breakpoints), those markers must also sit in the same locations each time. A nonzero `cache_read_input_tokens` in `usage` shows that a hit occurred.